Picking up interrupted server-tool work on the Claude API takes one more request. The application submits the conversation again, this time containing the response that came back unfinished, and Claude carries on from the point where it stopped. This is the continuation for a paused turn, the state marked by `stop_reason: "pause_turn"` when Anthropic's internal tool loop reaches its iteration cap.